**Onboarding a `search` namespace to Claude API access. Plan: shorten the existing `/ns/inference/*` prefix so it covers both. Fine?**

Don't widen it. Give the new namespace its own federation rule and its own Anthropic service account. In Workload Identity Federation, a `subject_prefix` scoped by path segment, such as `spiffe://prod.example.com/ns/inference/*`, matches every SPIFFE workload registered under that namespace. Leave that rule alone and add a second one:

```json
"match": {
  "subject_prefix": "spiffe://prod.example.com/ns/search/*",
  "audience": "https://api.anthropic.com"
}
```

Point the new rule's `target` at a service account created for `search`. A namespace-wide prefix is appropriate only when all workloads under that path should map to the same Anthropic service account.